**I heard every organization that gets Anthropic's Code Review can claim $10,000 in credits and use them any time until January 2027. True?**

That version gets several conditions wrong. With the general availability of Code Review, Anthropic offered Code Review credits of at least $10,000, but the offer was made to eligible Claude Enterprise organizations, even though Code Review itself is available to both Team and Enterprise. January 15, 2027 is the deadline for claiming the credits, and the time to spend them is shorter: they expire 30 days after the organization claims them. Anthropic also states that terms apply.